**The Design plugin for Claude: purpose and scope**

Design is a plugin listed in the Claude Marketplace on claude.com. Its listing states the purpose as accelerating design workflows and describes the range of that work with the phrase "From exploration to pixel-perfect specs." The phrase marks two ends of a designer's process: the open-ended stage in which ideas are explored, and the exact specifications that describe a finished design.

Six areas of work are named for the plugin. Critique is the review of a design for problems. Design system management concerns the shared set of design standards that a team works from. UX writing produces the text in a user interface. Accessibility audits check a design for accessibility problems. Research synthesis draws conclusions from user research. Dev handoff is the passing of a design to developers.

The example given for critique shows how a request to the plugin is phrased. Under the heading Design Critique, the listing offers this prompt: "Review this mockup for usability issues and consistency with our design system". One sentence sets two criteria. The first asks whether the mockup, a visual draft of a design, has usability issues. The second asks whether it matches the team's design system. That second criterion ties critique to another of the six areas, since the design system serves here as the yardstick for the review.